**Q: If I run a poll with Geekbot through Claude, I gather there's one tool for the results and a separate one for participation. Is that so?**

Yes, they are two distinct tools: `get_poll_results` and `get_poll_participation`. They make up half of the poll tools that the Geekbot integration for Claude provides. The other two are `create_poll` and `list_polls`. Geekbot, an assistant for Slack and Microsoft Teams, says in its Claude marketplace listing that it automates any kind of poll or survey, with employee feedback, developer pulse and leadership trust as examples. The listing also states that the feature requires a Geekbot paid plan.